**Q: I've been hunting for the Save button in Claude Design for ten minutes. Also, is chatting the only way to change things?**

There is no Save button, because changes in Claude Design save as you make them.

Chatting is one of three ways to refine a design:

- **By hand:** select elements, retype text and drag things around on the artboards yourself.
- **With a comment:** click one element with comments turned on, write your request and keep "Send to Claude" checked.
- **In the conversation:** ask Claude there for a larger change, such as a new state or another alternative.

A comment suits a change to a single element, while the conversation suits requests like adding empty, error and loading states on their own artboards.